**Decision guide: does the webinar "How Lovable scales with Claude" match your question?**

Anthropic and Lovable offer an on-demand webinar whose full title is "Building for production ready use-cases: How Lovable scales with Claude." Its stated theme, in the form of a technical deep dive, is why leading engineering teams pick Claude for production environments. The questions below map common interests to its announced topics.

**Are you asking how a company chooses and deploys a model?** The agenda includes how Lovable evaluates and implements LLMs (large language models) in production so that it can support diverse user personas, that is, different types of users.

**Do you want to know what a production team tracks?** One topic is what Lovable measures in terms of performance. The same topic covers how the company develops with Claude to ship the best outcomes for its customers, judged by velocity and code quality.

**Is your interest in particular models?** The session discusses Claude Opus 4.1 and Sonnet's 1M context window, which was new when the webinar was announced. A context window is the amount of input a model can work with at once. Anthropic's webinar page claimed that these provide "unmatched performance for production coding tasks." Read that phrase as Anthropic's claim about the models and features the webinar covered, and note that the page does not name a Sonnet version.

If any of these questions is yours, the webinar addresses it by its own description, and it can be watched on demand.